**`Anthropic::UnionOf`**

`Anthropic::UnionOf[Type1, Type2]` gives a field of an `Anthropic::BaseModel` input schema several possible types in the Anthropic Ruby SDK. With `Anthropic::UnionOf[String, Airport]`, where `Airport` is another `Anthropic::BaseModel` subclass, the value can be the string "JFK" or an Airport object. Including `NilClass` among the members, in the form `Anthropic::UnionOf[..., NilClass]`, constructs an arbitrary nilable type, meaning one that also accepts `nil`.

```ruby
required :origin, Anthropic::UnionOf[String, Airport]  # Either "JFK" or Airport object

Anthropic::UnionOf[String, NilClass]
```